**The default 30 MiB file size limit in Inference hooks**

The file size limit for Inference hooks file checks (beta, Claude Enterprise organizations) defaults to 30 MiB, and it bounds the file, not the request that carries it. A file frame that includes content is about a third bigger than the file inside, so at the default limit the AI security server can receive about 40 MiB in one request. Anthropic doesn't compress these requests. By contrast, a file frame sent without content is small.